**Q: How do I read my Linear inbox through the API, and what does a notification contain?**

The inbox comes from the `notifications(filter, first)` query. According to the Linear GraphQL API reference in the `linear-api` skill of Anthropic's claude-tag-plugins repository, that query returns the inbox of the authenticated user, meaning whoever's credentials made the request. It takes a `filter` to narrow the results and `first` to set the page size.

For notifications about issues, the type to know is `IssueNotification`. The reference lists six fields on it: `type`, `readAt`, `snoozedUntilAt`, `issue`, `comment` and `actor`. Two of them, `readAt` and `snoozedUntilAt`, are also the values you can set through the `notificationUpdate` mutation to mark a notification read or to snooze it.